**A quick test link can outlast the test**

Connecting an AWS account or Google Cloud project to whichever Anthropic organization is handy, just to try end-customer attribution for Claude, creates a tie that you have no way to remove yourself. The organization deserves a careful choice first. A company that offers zero data retention (ZDR) to end customers has another task before that point: planning traffic separation with its Anthropic account team. Both steps precede user profile linking.